Net pay + employer taxes + contractor wages is the figure compared with a ledger's payroll expense lines during a month-end close in Anthropic's Small Business plugin. With GBP 14,210 net, GBP 1,660 in employer taxes and GBP 2,400 for contractors, the sum is GBP 18,270. The monthly totals come from whichever payroll system is connected, Gusto or QuickBooks Payroll, which are treated as peers. This cross-check is Step 5a of the month-end-prep skill.